**Q: Inside a container, localhost means that container. So how does cloudflared reach the proxy on port 8080 in a Claude Platform MCP tunnel?**

The two containers share one network namespace. In the Docker Compose file for MCP tunnels (research preview), `cloudflared` joins the namespace of the `mcp-proxy` service, so `localhost:8080` from `cloudflared` reaches the proxy:

```yaml
cloudflared:
  command: tunnel --no-autoupdate run --url http://localhost:8080
  environment:
    - TUNNEL_TOKEN
  network_mode: "service:mcp-proxy"
```

The `network_mode` line is what makes that `--url` value work. `cloudflared` takes one environment variable, `TUNNEL_TOKEN`. With programmatic access you fill it from the file that setup wrote, `export TUNNEL_TOKEN=$(sudo cat data/tunnel-token)`, before `docker compose up -d`.